Logs from a sports-scouting tool puzzle its developer: the lead agent has a tool for starting helpers, yet almost every report comes from the lead alone. Anthropic saw the same pattern with Claude Opus 5.5 on the Claude API. In its team runs, a lead agent could start helper agents of the same model through a tool, with no cap on their number.

Without the two time changes (a time-matters sentence and an elapsed-time clock), the lead started a helper in only 5 of 300 attempts on DRACO, a deep-research benchmark. It did so in 13 of 1,479 attempts on Humanity's Last Exam and in none of 280 on a physics problem set.

That matters when reading Anthropic's team figures. They mostly show the lead agent working alone, with the team's own instructions and tools, so they say little about work spread across many helpers.